**Decision guide: configuring a regulated function in Claude Enterprise**

When a Claude Enterprise deployment includes a regulated function, handle it as one posture through the ordinary system rather than as five separate exceptions. The model here is Payments & Trust, the regulated function at Pluto, the example company in Claude Academy's deployment course.

*Where do its members sit?* They belong in their own group, so the union rule gives them nothing broader than that group's role.

*Which products do they get?* They get the same surfaces as their neighbors, with Claude Code held until visibility reporting is in place. Pluto granted Claude chat and Claude Cowork to every group and gave Claude Code to Engineering and Platform first, while the payments-eng group waited. Connectors are scoped per group and are read-only for payments-eng. These holds avoid security escalations without significantly impacting adoption.

*Who reviews what they build?* Payments & Trust is approve-first, so its customizations don't become a security escalation. Most other Pluto groups follow "open build, reviewed spread": members build freely and share within the group, and a reviewer handles anything beyond it.

*Is their spend cap special?* The group cap is sized like any other group's, and every increase request gets a look before approval.

*How long is data retained?* Pluto sets its organization-wide retention to the shorter window that Payments & Trust requires, with the Compliance API on and a named reader in the security review.

*What if the whole organization is regulated?* In that case, this set of answers is the baseline.